Deleting Zoom cloud recordings is split across two endpoints depending on how much is removed, and each has its own granular OAuth scope in the Zoom plugin's granular scopes reference (Anthropic's knowledge-work-plugins repository). When the target is the recordings of a meeting or webinar, the scope is `cloud_recording:delete:meeting_recording`. When the target is a single recording file, it is `cloud_recording:delete:recording_file`. In both cases the reference also lists an `:admin` form and a `:master` form, such as `cloud_recording:delete:meeting_recording:admin`.